Every time a gym franchise opens a location, its developer clones the class-scheduling agent because the new site has its own login to the booking server. Nine near-identical copies now need the same edits.

Claude Managed Agents removes the need for copies by splitting its beta MCP (Model Context Protocol) connector setup in two. Agent creation declares which MCP servers to connect to, by name and URL. Session creation supplies the authentication by referencing a vault, a collection of credentials registered beforehand. One agent definition, holding no secrets, serves all nine gyms, and each session names the right vault. In Python:

```python
session = client.beta.sessions.create(
    agent=agent.id,
    environment_id=environment.id,
    vault_ids=[vault.id],
)
```

The `agent` value stays the same across locations while the vault changes. On Amazon Bedrock, AgentCore Gateways take the place of server URLs.